A QA automation agent has a mixed tool list: a custom `file_bug` function, an MCP server's tools and a browser for clicking through staging pages. While moving to Claude Sonnet 5.6, the developer writes a loop that adds `strict: true` to every entry, hoping all calls will follow their schemas.

That loop is too broad. The flag turns on strict tool use in the Claude API, and it belongs only on tools that need it. On Claude Sonnet 5.6, the MCP, computer use and browser use toolsets don't accept `strict: true`.

The developer should apply the flag selectively. The `file_bug` tool is the candidate, because the bug tracker depends on its argument shape, and its schema then needs `additionalProperties: false` on every object. The MCP and browser use toolset entries go into the request without the flag.